Hoping to land a lower unit cost on a new gasket, a junior buyer thinks about rounding next year's expected volume well up. The part has never been purchased before, so her other idea is to leave volume out altogether.

The `supplier-quote-request` skill in Anthropic's Claude for Manufacturing plugin, which prepares quote requests going out to suppliers, rules out both moves. Its instruction to Claude is direct: "Never inflate a forecast to get a better price." A forecast goes into the request clearly labelled as a forecast. Where there is no usage history, Claude says so in the request rather than omitting the volume. The skill's sample wording for that case is *no purchase or receipt for this material in the window searched, 2026-06-01 to 2026-08-31*, which tells suppliers what was looked for and over which dates.